**Skipping the input token count when asking Claude for long output**

An application may want as much output as fits in the context window while not knowing how large its prompt is. The Claude Messages API makes the calculation unnecessary: the application asks for a generous amount, such as `max_tokens=20000`, and looks at why generation ended. In the Anthropic Python SDK, the call can look like this:

```python
response = client.beta.messages.create(
    model="claude-opus-5-6",
    max_tokens=20000,
    messages=[{"role": "user", "content": prompt}],
)
print(response.stop_reason)
```

If the window filled up first, the printed value is `model_context_window_exceeded`, and the response should be treated as truncated.